**Q: Grouped the Claude Enterprise user cost report by Slack channel and got null channel IDs. Does null always mean "not Slack"?**

Not always. In the legacy `GET /v1/organizations/analytics/user_cost_report` endpoint, `slack_channel_id` is the Slack channel the usage originated from, and it is populated only when `slack_channel_id` is in `group_by[]`. Even then it is null in three cases: usage outside Slack, some Claude Tag (Claude in Slack) usage that has no channel recorded, and usage recorded before channel attribution was enabled.

This report also covers only cost attributed to a user account, which leaves out Claude Tag usage in Slack channels. It requires a Claude Enterprise plan and an API key with the `read:analytics` scope.